Claude Models on Google Cloud (Anthropic managed) has a listing on Google Cloud Marketplace, and subscribing to that listing has an effect on accounts. The subscription creates a separate Anthropic organization for the customer's Google Cloud project. This organization stands apart from any Anthropic organization the company already has. Anthropic adds a warning: a customer with a discount should talk to their account representative before starting.